**How to test a startup idea without fooling yourself**

These steps draw on the Idea stage advice in Anthropic's Founder's Playbook for AI-native startups. They address what it calls loss of objectivity, the tendency of passionate founders to confirm what they already believe.

1. **Know the risk in your own prompts.** The playbook warns that AI follows your direction. A request to validate your idea returns supporting evidence, and a request to size the market returns a number that makes the TAM (total addressable market) look fundable. The result can be a well-researched-looking case for a bad idea that feels like due diligence. Its summary is "Confirmation bias now comes with a research engine."

2. **Write something that can be tested.** "People struggle with expense reporting" is only an observation. The playbook's illustrative hypothesis names finance managers at mid-market companies, says they spend four-plus hours a week reconciling submissions, and blames tools that don't integrate with their accounting software.

3. **Point the AI the other way.** The playbook's antidote is the same tool aimed in the opposite direction. It says AI will pressure-test an idea just as thoroughly as it validates one, so ask it to challenge your hypothesis.

4. **Use any prototype as a prop.** A working prototype is easy to mistake for evidence that you are solving a real problem, and the playbook says it is not. Bring it to conversations with potential users to pressure-test the idea, and treat those conversations as the real evidence.

5. **Act on what turns up.** If research and structured adversarial thinking show that the idea needs revision, the playbook says that is your signal to pivot.